Fast mode for Claude Opus 4.8, which runs the model at 2.5 times its normal speed, was priced at $10 per million input tokens and $50 per million output tokens when Anthropic announced it on May 28, 2026. Anthropic described those rates as three times less expensive than fast mode had been on earlier models, or a third of the earlier cost. The feature was then a research preview, available only on the Claude API.